`response.stop_reason == "compaction"` is the basic Python SDK check for a pause caused by `pause_after_compaction` in beta threshold compaction (automatic summarization in the Claude Messages API). On a match, append the response content as an assistant message and call `client.beta.messages.create` again with the same beta and a `compact_20260112` edit. The check misses a summary blocked with stop reason `refusal`.

```python
if response.stop_reason == "compaction":
    messages.append({"role": "assistant", "content": response.content})
    response = client.beta.messages.create(
        betas=["compact-2026-01-12"],
        model="claude-opus-5-6",
        max_tokens=16000,
        messages=messages,
        context_management={"edits": [{"type": "compact_20260112"}]},
    )
```